The list response for Bundles (named sets of access for Claude in Slack) in the beta Claude Tag API is paginated, with `data` holding the items and `next_page` beside it. The newest Bundle comes first. Every item has `type` set to "bundle", plus `id`, `display_name`, `description`, `instructions`, `created_at`, and `updated_at`. Only Claude Enterprise organizations can call this API.

```json
{
  "data": [
    {
      "type": "bundle",
      "id": "capp_011CZkZjLP1cWxj5EtMmdgbq",
      "display_name": "Support tools",
      "description": "Issue tracker and the support runbooks repository.",
      "instructions": "Check the support runbooks before you answer a customer question.",
      "created_at": "2026-09-12T08:15:30Z",
      "updated_at": "2026-09-30T13:02:47Z"
    }
  ],
  "next_page": null
}
```